**Q: Our SEP went through. What's the actual mechanical step to move our MCP extension to its new stage?**

It is a directory move. Under SEP-3392 (created 2026-09-25), a Model Context Protocol extension changes stage when its specification moves to another stage directory, such as from `specification/experimental/` to `specification/beta/`, or to `specification/archived/`. An Extension Maintainer (someone listed in the repository's `MAINTAINERS.md`) opens the pull request that makes the move and links the SEP that the change requires, if there is one. A Core Maintainer approves it. No other change to an extension repository needs Core Maintainer approval. Plan for broken links as well: GitHub does not redirect a moved path, so the Extension Maintainers update whichever links the move breaks.